A game studio's developer, Tunde, runs a design assistant on the Claude API through day-long planning conversations. When the transcript nears the context window limit, he deletes the oldest messages by hand, and the early decisions about the save system vanish with them.

Compaction fits this problem better than deletion. It takes a conversation that is nearing the limit, summarizes its contents, and reinitiates the conversation with that summary. The aim is a high-fidelity distillation, so the agent continues with minimal performance degradation. The summary preserves architectural decisions, unresolved questions and key facts, and it discards redundant content. Tunde's save-system decision and his open question about multiplayer are the kind of material it is meant to keep. He turns on server-side compaction with the identifier `compact_20260112` and the beta header `compact-2026-01-12`. Because compaction is lossy by design, some details will still be dropped.